An operations analyst at a logistics firm keeps a price table in a spreadsheet and multiplies it against token counts to see what each shipment-tracking agent session has cost so far. Keeping the formulas current is tedious.

Claude Managed Agents (beta) tracks a cost figure itself. Each `session.usage` event, a periodic snapshot of the session's cumulative usage, can include `usage.list_cost`. This optional field is a `BetaMonetaryAmount` holding the cumulative cost of the session across all turns, priced at public list rates. Because it is cumulative, she reads the newest snapshot instead of adding snapshots together:

```bash
curl -G https://api.anthropic.com/v1/sessions/$SESSION_ID/events \
    --data-urlencode 'types[]=session.usage' \
    -d order=desc -d limit=1 \
    -H 'anthropic-version: 2026-10-21' \
    -H 'anthropic-beta: managed-agents-2026-04-01' \
    -H "Authorization: Bearer $ANTHROPIC_API_KEY"
```

Her report should label the number as a list-rate cost.